**`clusterIP` lookup for `closed` mode in self-hosted Claude Managed Agents**

The `kubectl` command below prints the cluster IP address of the `cma-server` Service in a self-hosted Claude Managed Agents install on Kubernetes. Run it once the server is installed:

```bash
kubectl -n cma-server get svc cma-server -o jsonpath='{.spec.clusterIP}'
```

Sandboxes, the pods that run an agent's tools, need this address when `egress.mode` is `closed`, because that mode gives them no DNS. Where the server values file sets `earlierNames: true`, the Service is called `cma-onprem`. Substitute that name in the command and in the `name` value of the `egress.closed.hosts` entry in `cma-values.yaml`.